**Postmortem: second turns failed after a hand-written stream parser shipped (Claude API)**

*Summary.* A chat service replaced the Claude SDK's streaming helper with its own event loop. First replies displayed normally. Follow-up messages failed whenever the earlier reply had included thinking, the reasoning that Claude returns in `thinking` blocks.

*What the logs showed.* Each failure was a 400 `invalid_request_error` of this form:

```text
messages.{i}.content.{j}: Invalid `signature` in `thinking` block
```

*Cause.* A thinking block carries a `signature`, and in a stream the signature arrives through a `signature_delta` event. The new loop ignored that event, so it saved blocks with an empty signature. The Claude API rejects a signature that is empty, shortened or changed.

*A fix that failed.* An engineer deleted the empty field before resending. The error changed to `messages.{i}.content.{j}.thinking.signature: Field required`, which is what a block rebuilt without its signature gets. Filling in a made-up value was no option either, because a thinking block can't be written by hand. Only the block from the response, with its complete signature, is valid.

*The fix that worked.* The service went back to assembling each streamed message with the SDK's helper, which keeps the `signature_delta` event, and it now stores the assembled blocks untouched.

*Follow-up.* The logs had cut error text short and recorded no response headers. A support request about a thinking problem needs the `request-id` header of the response and the entire error message, so the service now logs both for every failed call.